# Field diary: a week-long research agent and its second compaction

*An example agent on `claude-mythos-5-2`, using Claude API compaction (beta header `compact-2026-09-04`) and sending thinking blocks back.*

**Monday.** First compaction. The API returned a compaction block summarizing the early turns, and I kept the last few turns after it.

**Tuesday.** I wanted shorter notes from the agent. Editing `system` could have invalidated the thinking in the kept turns, so I left `system` and `tools` alone and appended the instruction to `messages`, as a `role: "system"` entry after my new `user` message.

**Wednesday.** Second compaction. The new block takes in Monday's summary plus all messages after it that I included in the request. The turns I left out are its kept turns. Their thinking was produced while Monday's block was in place and is bound to that block. It survives today's compaction because the conditions held: same model with preserved thinking, same `system` and `tools`, kept turns unchanged and directly after the summarized messages.

**Thursday.** Tuesday's system message was among the summarized turns, so its text instruction no longer applies. A per-message effort level would have lapsed the same way. Instructions, effort levels and tool changes can all be stated again, so I put the instruction in a fresh `role: "system"` message directly after today's `user` message.

**Friday.** The writing phase needs a different `system` prompt and a different `tools` list. This time I compacted the entire conversation, kept no turns, and changed both parameters on the following request. With nothing kept, the change had no kept thinking to invalidate.